A high-school physics teacher is building a helper that runs the small simulation programs students hand in and reports what each one printed. He does not want that code executing on his laptop, and he has no interest in renting and patching a server for it.

Cloud sandboxes in Claude Managed Agents fit both wishes. A cloud sandbox is an isolated Linux container on Anthropic-managed infrastructure, and it is where a session's tools and code run. When the teacher's agent executes a student's program during a session, that execution happens inside the container. Anthropic manages the underlying infrastructure, so the teacher has no machine of his own to provide. Because the containers run Linux, the commands and programs he plans for need to suit that operating system.